**`effort`, `task_budget` and `adaptive` in the agentic search harness**

`effort`, `task_budget` and `adaptive` are the settings that steer Claude in the Claude Cookbook's agentic search harness, a Python loop on the Messages API that runs `claude-sonnet-5-5` in its demo. `effort` and `task_budget` tell Claude how hard to work. `adaptive` thinking tells it how to think. Parameters like these matter little in short conversations and become important once an agent runs 30+ tool calls across hundreds of thousands of tokens.